Exploratory testing sessions stored in TestDino can be browsed, inspected, created and updated from an AI coding agent. Four session tools serve that work, namely `list_sessions`, `get_session`, `create_session` and `update_session`. Instructions for using them are gathered in a skill headed "TestDino Exploratory Sessions" and named testdino-sessions. It ships with the TestDino plugin, which is kept in the GitHub repository anthropics/claude-plugins-community.